# Troubleshooting: a nightly Claude Code job exits with code 1

**Symptom.** A scheduled job or CI job ran Claude Code for weeks under a developer's sign-in to an organization managed through the Enterprise Admin Console. Now Claude Code won't start, prints the message that a developer would see, and returns exit code 1.

**Cause.** The organization sign-in has ended, and a job that depends on it can't start Claude Code afterward. On Claude Code 2.1.347 and later, check earlier job output, because those versions print the sign-in's end date ahead of time.

**Fix A: renew.** In the job's account, run this command, and repeat it about every three weeks:

```bash
claude auth login
```

**Fix B: drop the sign-in.** Sign the account out, then give the computer a provider and managed settings so that the job runs without a sign-in:

```bash
claude auth logout
```

**If the organization uses in-app sign-in.** In-app Google, Workforce Identity, or Entra ID sign-in is a second sign-in, to the cloud provider, and the job's account needs it as well. Run `/login` in Claude Code in that account. It survives a renewal when `claude auth login` signs in the same Claude account before the organization sign-in ends. Since this job's organization sign-in has already ended, `/login` has to be run again.

**If the in-app sign-in ends on its own.** Claude Code uses a refresh token to renew Workforce Identity and Entra ID sign-ins. An identity provider may return none, for example when **Omit offline_access** is on, and the in-app sign-in then lasts only until its token expires. Give the job's computer its own credential, set in managed settings that also name your organization. Without the organization's ID, the computer ignores the console completely.